`IndexedDB/`, `Local Storage/`, and `Session Storage/` are three folders in the application-data directory of Claude Desktop on third-party (3P). They hold renderer-side UI state, such as window layout, recent folders, and preferences. Interface state is not all they contain: messages that the user typed and didn't send are also there, and those can include the files attached to them.